**Decision guide: classify, restructure or escalate**

These questions follow the logic of the worker-classification skill in the employment-legal plugin of Anthropic's claude-for-legal repository, which evaluates an engagement before it starts.

**Which label fits?** The skill chooses among Employee (W-2), Independent Contractor (1099), Temp via staffing agency, Vendor/SOW, and Unclear / close call. The last is for facts that cut both ways under one or more tests, and Claude is told to identify the problem test and explain why.

**Is a third party involved?** If the worker will be on a staffing agency's payroll, the company is a client, yet co-employment risk arises if it exercises day-to-day control; the applicable joint-employer standard should be researched where relevant. If a vendor entity employs the worker in a company-to-company deal, the skill regards that as the cleanest structure, provided the facts support it.

**Is any prong contested?** A prong is one element of a test. Some are fact-sensitive and heavily disputed in case law, so a stated test may still have an unsettled application. The skill has Claude identify these openly and flag any that need attorney judgment or have drawn recent litigation in the jurisdiction.

**Does an escalation trigger apply?** Escalate if any of these is true:
- The jurisdiction uses a strict test and the work is core to the business. Do not proceed without counsel review.
- The config notes a prior misclassification settlement or audit, which brings heightened scrutiny.
- The worker will supervise employees or hold significant budget authority.
- The engagement should run past 12 months with no clear project endpoint.
- A contested prong's outcome changes the classification.

Team-specific triggers recorded in `~/.claude/plugins/config/claude-for-legal/employment-legal/CLAUDE.md` count as well.